`ScheduleWakeupInput` is the TypeScript Agent SDK type for input to Claude Code's `ScheduleWakeup` tool, which fires a prompt once after a delay. It has five fields: a number, two strings and two Booleans.

```typescript
type ScheduleWakeupInput = {
  delaySeconds?: number; // required unless stop is true
  reason?: string; // required unless stop is true
  prompt?: string; // required unless stop is true
  noop?: boolean;
  stop?: boolean;
};
```

Although TypeScript marks all five as optional, `delaySeconds`, `reason` and `prompt` must be present except when `stop` is `true`.